**Q: I'm new to this. Does the person I send my Claude artifact to need their own Claude login?**

That depends on how you share it. If the artifact is shared with specific people or with your organization, they sign in to Claude to open it. Organization-wide sharing, available on Team and Enterprise plans, opens only for people signed in to that organization. Most artifacts shared with "Anyone with the link" open without a Claude account or sign-in, though some show part or all of their content only after the visitor signs in. Sheets and older docs need sign-in even with a link. Legacy artifacts, which show "Publish" or "Share & copy link" instead of "Share," follow their own rules.